**I've administered Salesforce for years, so I want to confirm an assumption before our reps start using the Claude plugin. It sticks to whatever access each person already has in Salesforce, correct?**

Yes. The claude.com changelog entry for Salesforce in Claude states: "The plugin works within your existing Salesforce permissions." After an admin connects Salesforce for the organization, each user signs in to the plugin with their own Salesforce account, and the permissions that user already holds are the ones that apply. A rep who researches an account or updates Salesforce from Claude does so inside the access already granted to them in Salesforce.